**Seeing who is in an RBAC group and adding someone (Anthropic TypeScript SDK, beta)**

Finding out who belongs to an organization's role-based access control (RBAC) group and putting a new member into it both use one endpoint path, /v1/organizations/rbac_groups/{rbac_group_id}/members. A GET reads the membership and a POST adds to it. The Anthropic TypeScript SDK exposes the read as `members.list`, whose result type is `BetaRBACGroupMembersPageCursor`, and the write as `members.add`, whose result type is `BetaRBACGroupMember`. Both sit under the beta namespace `client.beta.organization.rbacGroups`.

```ts
const members = await client.beta.organization.rbacGroups.members.list(rbacGroupID, { ...params });
const added = await client.beta.organization.rbacGroups.members.add(rbacGroupID, { ...params });
```